**Must the new budget be larger than the old one to resume?**

*My Claude Managed Agents session is idle with `stop_reason: budget_reached`. I've always assumed the rule is "set a bigger cap than before." Is that right, and can I just drop the limit?*

The comparison that matters is with the consumed list cost, the spend that the session has tracked so far. The new budget must be above that figure. Whether it is higher or lower than the old cap is not the test. The `session.usage` event that came just before the idle shows the session's `list_cost`.

You can also remove the limit altogether by updating the session's budget to null:

```json
{ "budget": null }
```

With either choice, an accepted update resumes the paused work automatically.